After creating a fourth secretless credential, a developer at a language-school network notices that the same long URL has come back in every response. She suspects a caching bug.

The repetition is expected. With workload authorization grants (WAG), a by-request beta in Claude Managed Agents, all of an organization's `wag` credentials share one issuer URL. It appears as `issuer` in the `auth` object of the creation response:

```json
{
  "type": "wag",
  "mcp_server_url": "https://mcp.example.com/mcp",
  "aud_tenant": null,
  "scope": "tickets:read",
  "issuer": "https://identity.anthropic.com/issuers/iss_abcdefghijklmnopqrstuv"
}
```

The URL identifies the organization in every grant Anthropic signs, and it doesn't open in a browser. She registers the full URL with the MCP server's authorization server and gives her agents access there. The place to do so depends on the server, so she looks in its documentation or admin settings.